**Q: I noticed there's an `auth` object on Claude Tag Bundle credentials. Doesn't that mean the bearer token is in there when I list them?**

It isn't. In the example response for the Claude API's beta List Bundle Credentials endpoint, `auth` shows the authentication type and the header name, with no value attached:

```json
"auth": {
  "headers": [
    {
      "name": "Authorization"
    }
  ],
  "type": "bearer"
}
```

From this you can tell that the example credential is of type `bearer` and involves a header named `Authorization`. The entry in `headers` contains only `name`, and the token itself is absent. That matches how the endpoint works overall: listing a Bundle's credentials returns no secret.